Example management is a feature of the Anthropic Console, announced on October 14, 2024, for handling multi-shot examples (several examples supplied with a prompt) in a structured format directly in the Workbench. It makes it easier to add new examples with clear input/output pairs or to edit existing ones. When a prompt has no examples, Claude-driven example generation can automatically create synthetic example inputs and draft outputs.